**We bumped the Zoom Meeting SDK version in our iOS project and things that used to work are now broken. With limited QA time, where do we look first?**

Start with your custom UI extensions. The "iOS Common Issues" guide in the Zoom plugin for Claude, found in Anthropic's `knowledge-work-plugins` repository, says to re-test those first after an upgrade because they are usually the most drift-prone. The guide says "usually", so this is a sensible starting point and not a guarantee that the regression lives there.

Its other step for upgrade regressions is to compare protocol and category signatures against the prior version. Lining up the old and new declarations shows which signatures changed between the two SDK versions.